Oluwaseun, a freelance data analyst on a Mac, saved several provider setups in Claude's settings window. He opens the folder behind them, finds a handful of files, and wonders which setup is active and whether his API keys are readable there.

He is looking at `configLibrary`, the local configuration location of Claude Desktop on third-party (3P). On macOS it is `~/Library/Application Support/Claude-3p/configLibrary/`. It is a directory, and the in-app configuration window (**Developer → Configure Third-Party Inference…**) writes to it.

Each saved configuration is its own `<id>.json` file. Next to those files, `_meta.json` records which saved configuration is applied, so that file tells him the active one. As for the keys, where the app can use the device's secure storage, API keys in these files are encrypted for the OS user account that saved them. The encryption depends on that secure storage being usable.